**Decision guide: does "Best Practices for Government: Expanding Claude Across Your Department" fit a department's situation?**

Anthropic scheduled this webinar for January 20, 2027, 3:00 to 4:00 PM GMT. The questions below match a government department's position against what Anthropic listed for the hour.

*Can the department already access Claude through its cloud provider?*
If so, it is the intended audience. Anthropic addressed the webinar to departments that have this access and whose next goal is to bring Claude to their teams.

*Is it unclear which people need to be involved?*
The agenda included an item headed "Who to bring in." For each area of a rollout, it separates two roles: the person who can say yes and the person who does the work.

*Does the department lack a starting plan?*
Under the heading "How to get started," the agenda offered a simple roadmap. It also offered a template worksheet, which attendees fill in for their own department.

*Does the department work in AWS and have an interest in Claude Managed Agents?*
The last item on the agenda was how Claude Managed Agents can run in the AWS environment that the department already trusts. AWS is the only cloud named in that item.

Three Anthropic staff were listed as speakers on these topics: James Lowe and Aidan Patrick, both Members of Technical Staff, and Nini Mishra of Public Sector Customer Success.